Some experimental features and new model capabilities can be used ahead of their arrival in the standard Claude API. A developer reaches them by sending a beta header with the request. For instance, streaming status lines about Claude's current work during reasoning, a Messages API beta called thinking titles, depends on the header `thinking-display-titles-2026-12-01`. Setting `thinking.display` to `"titles"` without that header produces a 400 error.